Suppose a member of a Claude Enterprise organization builds a summary formatter skill and wants two named colleagues to run it. The member can share it with them directly, and the same goes for a plugin (a bundle of skills and other components) that the member made. The colleagues get to use it, with no ability to edit it. The setting that allows this is Skill sharing, which starts out on except where the organization has set a skills preference.